**Passing a start time to the legacy usage report**

A value such as `2024-10-30T23:58:27.427722Z` is an RFC 3339 timestamp, the format in which the Claude API's legacy usage report expects the start of the reporting period. It travels as a query parameter of a `GET` request, which curl sends through this pair of flags:

```bash
curl -G https://api.anthropic.com/v1/organizations/usage_report/messages \
    -H 'anthropic-version: 2026-10-21' \
    -H "Authorization: Bearer $ANTHROPIC_API_KEY" \
    -d 'starting_at=2024-10-30T23:58:27.427722Z'
```

The parameter is `starting_at`, the flags are `-G` and `-d`, and the endpoint is Get Messages Usage Report. For new work, Anthropic points to `GET /v1/organizations/analytics/usage` in the Usage and Cost Analytics API.